Five volunteers are organizing a neighborhood food festival. Each has been collecting ideas separately, and Devon, who chairs the group, wants one place where all of them can add thoughts and have an AI model work alongside them.

Claude Whiteboards fits this need. It is a Claude feature in which a team brainstorms with Claude on one shared board, so the volunteers' ideas and Claude's work sit in the same place. Anthropic's Claude changelog lists it under the product Claude and the feature Artifacts, in an entry titled "Claude Whiteboards is now generally available."

One condition matters for Devon's group: on the Free plan, boards can't be shared by link or invite. The Help Center is where the changelog directs people to get started.